**Briefing: the signaling WebSocket in Zoom RTMS**

*Subject.* Zoom RTMS streams media from a Zoom session to an outside server. Its first connection, the signaling WebSocket, is the control plane, and a separate media connection carries the data. This briefing draws on the RTMS reference in the partner-built Zoom plugin in the anthropics/knowledge-work-plugins repository.

*Duties.* Five jobs belong to signaling. Authentication validates the signature and establishes the session. Media server discovery tells the client where the Media Server is. Stream control covers the start and stop streaming commands. Heartbeats keep the connection alive. Event notifications report participant join/leave and sharing start/stop.

*Setup messages.* The client opens with a Handshake Request, `msg_type` 1. The Signaling Server returns a Handshake Response, `msg_type` 2, which contains `media_server.server_urls` and is how discovery happens. Once the handshake on the media connection has finished, the client sends Client Ready, `msg_type` 7, over the signaling socket.

*Rationale for a separate socket.* The plugin's reference names four benefits. Control logic does not interfere with media streaming. Signaling servers and media servers scale differently and can do so independently. A media reconnection needs no fresh authentication, which isolates faults. Each media type can also have a connection of its own, an arrangement called Split Mode.

*Product coverage.* Meetings, webinars and Video SDK sessions all use this same two-phase design. They differ only in the initial webhook event name and in the payload's ID field, and once a client is connected the signaling and media protocols match across products.